# Worked Example: A Professor Reads the Cohort Summary

Suppose a clinic professor has run `/semester-handoff`, the offboarding skill in the legal-clinic plugin of Anthropic's claude-for-legal repository, and opens the cohort summary it produces. The figures and names below are hypothetical.

```markdown
**Departing students:** 4
**Incoming students:** 5
**Active cases transitioning:** 3
**Cases closing at semester end (no transition):** 1

## Transitions

| Case | Outgoing | Incoming | Practice area | Urgency |
|---|---|---|---|---|
| case-a | Ana | Ben | Housing | urgent |
| case-b | Cy | TBD | Housing | deadline within 2 weeks |
| case-c | Dee | Eli | Immigration | standard |
```

The four counts at the top give the size of the turnover: who is leaving, who is arriving, how many active cases transition and how many close. Each row of the Transitions table then names the case, the outgoing and incoming students, the practice area and an urgency rating. The template allows three ratings, and all three appear here: standard, deadline within 2 weeks, and urgent.

The row for case-b shows "TBD". The skill left it that way because it does not choose incoming students. The professor makes the assignment, and the skill only records it.

Further down, "Notes for professor" covers three things. It flags for closer supervision any case that raised concern about student performance. It notes cases where the outgoing student is willing to stay on consult, so Ana's offer to advise Ben would appear there. It also reports patterns across handoffs. Since both housing cases are time-pressured, a note could suggest front-loading ramp exercises, the onboarding work of the `/ramp` skill, on housing.